# Approving and Denying a Connector Request, Compared

The beta Connector Requests API on the Claude platform gives an organization two ways to decide on its members' request for a directory connector. Both are POST calls that name the connector by its `directory_connector_id`.

| | Approve Connector Request | Deny Connector Request |
|---|---|---|
| Call | `POST /v1/organizations/connector_requests/{directory_connector_id}/approve` | `POST /v1/organizations/connector_requests/{directory_connector_id}/deny` |
| Effect on waiting members | Every one is approved | Every one is denied |
| Effect on the connector | It is enabled for the organization | With `block`, it is also blocked |
| Error when the opposite decision stands and no member is waiting | `connector_request_denied` | `connector_request_approved` |

The two calls treat waiting members alike, since each decides for all of them. They differ in what happens to the connector. Approval turns it on for the organization, while a denial blocks it when `block` is used, after which members can no longer ask for it.

Each call has an HTTP 400 error that is named for the earlier decision. A request that was denied and has no member waiting cannot be approved, which `connector_request_denied` reports with details of type `BetaConnectorRequestDeniedErrorDetails`. The way forward is to enable the connector in claude.ai's settings, or to remove any Connector Request Block and approve once a member has asked again.

In the other direction, a request that is already approved and has no member waiting cannot be denied. That case is `connector_request_approved`, with `BetaConnectorRequestApprovedErrorDetails`. An organization that does not want members to ask for the connector again should set a Connector Request Block.